Budgeting for 1,000 square images of 1000x1000 px starts from 1,296 tokens apiece. At $4 USD per million input tokens on Claude Opus 5.6 (high-resolution tier), the total is roughly $5.18 USD; at $1 USD per million on Claude Haiku 4.5 (standard tier), roughly $1.30 USD. Swap in 3840x2160 px images, 4,784 tokens each on Opus 5.6, and that model's total rises to roughly $19.14 USD. Each figure is the model's input price times the image's visual tokens, the 28×28-pixel patches Claude processes.